**Q: If I switch an MCP tool off myself, Claude Code's `hipaa-default` mod treats it as blocked, right?**

A: Usually not. The mod refuses where `ceiling` is `deny`, which holds for an MCP tool blocked for the organization or the member's role, marked `always_deny` by a host, or named by a deny rule in managed settings. A person's or a repository's rule or switch is not a block. The exception covers two kinds of start: where Claude Desktop starts Claude Code through an SSH host's own launcher, and any start whose `--managed-settings` cannot be read. There a deny sent as `--settings` or `--disallowedTools` is a block and counts as managed, so a tool you switched off counts as blocked.